A skill's unique identifier appears in two places in the Anthropic Terraform provider's `anthropic_beta_skill` data source. A configuration can supply it as input through the optional string argument `skill_id`, and can read it back from the read-only attribute `id`. Neither the length nor the format of these identifiers is fixed, since both may change over time.

```terraform
data "anthropic_beta_skill" "mine" {
  find_one_by = {
    source = "custom"
  }
}

output "found_id" {
  value = data.anthropic_beta_skill.mine.id
}
```